Team review is strongly recommended whenever a section of generated brand guidelines amounts only to a best-effort recommendation. In Tribe AI's Brand Voice plugin for Claude Cowork, a section falls into this group if it shows at least two of the following weaknesses: limited specificity, conflicts between sources that remain unresolved, a need for significant interpretation, reliance mainly on indirect evidence, or dependence on one source alone. Under the plugin's confidence scoring methodology, such a section is rated Low confidence, the lowest of its three levels.